One more attempt on a new thread is what the Claude Managed Agents (beta) server usually gives a failed agent in a multi-agent run, and the remaining agents carry on in the meantime. After a second failure the decision passes to the workflow, the agent-written program being executed, which either handles the failure or allows it to end the workflow run. Ask the session's agent to report failures, because handling one can still leave the run ending as `completed`.